`limited` networking and the organization's MCP connector setting are the two Model Context Protocol (MCP) conditions that can make session creation fail in Claude Managed Agents (beta). With `limited` networking on the environment, creation returns a 400 error if the agent declares an MCP server whose host the environment does not allow. With the MCP connector turned off by an organization admin in the Claude Console, creating a session for an agent that has MCP servers fails as well. That Console setting is not available on Amazon Bedrock.